**What to send your administrator when an import keeps failing**

Two things go to your administrator when a claude.ai import in Claude Desktop on third-party (3P) fails again after retrying: the wizard's error code, when there is one, and a `.zip` report whose contents you have reviewed first. Your administrator can forward them to your Anthropic representative. Create the report before quitting Claude Desktop. It comes from **Help > Troubleshooting > Generate Diagnostic Report**, where **Export to file** produces the `.zip`.